The office manager at a law practice asks the firm's developer for a page listing the shared line appearances on its Zoom Phone account. The developer has worked with shared line groups before and is unsure whether the same permission works. In the Zoom plugin for Claude, the granular scopes reference (`skills/oauth/references/granular-scopes.md` in anthropics/knowledge-work-plugins) maps Zoom API endpoints to OAuth scopes and keeps Shared Line Appearance apart from Shared Line Group.

The endpoint "List shared line appearances" uses one of these:

```
phone:read:list_shared_line_appearances:admin
phone:read:list_shared_line_appearances:master
```

It is the only endpoint the reference shows under Shared Line Appearance. The list of shared line groups has a different scope, `phone:read:list_shared_line_groups:admin` or `:master`, so the developer picks the appearances scope for this page.